**Q: A teammate's pull request sets a Claude Managed Agents model to `claude-fable-5-2`. I only know Opus, Sonnet and Haiku. Typo?**

It's a real, supported ID. Besides Opus, Sonnet and Haiku models, the Claude Managed Agents beta supports models from two more families, Fable and Mythos.

The Fable models are `claude-fable-5-2`, `claude-fable-5-1` and `claude-fable-5`. The Mythos models are `claude-mythos-5-2`, `claude-mythos-5-1`, `claude-mythos-5` and `claude-mythos-preview`. That makes three Fable IDs and four Mythos IDs, with a preview ID only on the Mythos side. The model is set on the agent, which also covers the system prompt, tools, MCP servers and skills.